"Real shop time is not that tidy," says the claude-for-manufacturing consolidated dataset contract of two or more work orders whose run hours per unit, for one part and operation, agree within about 1%. Such agreement suggests the ERP posted the standard at close in place of the time taken. A second sign is actual run hours per unit landing within 1% of the routing's run standard, compared after a displayed unit conversion that is never written back to either tab. Code runs both tests, and one hit is enough to set `actuals_confidence` to `probable_standard` rather than `recorded`.